A second pass through a local session transcript can lack messages that the first pass would have shown. In the Claude Platform Compliance API, each new walk over the pages applies whichever retention boundary holds at its start, so anything that has since left the retention period is missing. This matters when `GET /v1/compliance/apps/sessions/local/{session_id}/messages` forces a restart with no `page` parameter. It does so through a 400 `invalid_request_error` with the text `The page cursor has expired. Restart the walk without a page parameter; results will reflect the current retention boundary.`